**Worked example: a denial compared with a failure in Inference hooks**

A Claude Enterprise organization runs Inference hooks, so its AI security server returns an allow or deny verdict on prompts and tool calls before Claude processes them. Two different events leave two different traces.

**Event one: the server denies a request.** An administrator has filled in **Custom blocked prompt message**, which accepts up to 500 characters and usually says who to contact or where to ask for an exception. The server supplies a per-request `deny_reason`. The user's message is that reason, a blank line, and then the custom text:

```text
This request isn't allowed by the current policy.

Ask the IT help desk if you need an exception.
```

Had no custom text been set, a built-in default would tell the user to contact their administrators. With the appended message switched off, only the `deny_reason` would show. Denied files use the same message. In the endpoint health area of the settings page, denials feed **Block rate**, their share of the server's verdicts, which appears while the rollout percentage is below 100.

**Event two: the server answers with status 413.** Any HTTP status other than 200 is a failure. **Recent errors** shows the time, the type `DlpWebhookStatusError`, and the category `webhook_error`, which marks a problem with the endpoint or the connection to it. The entry can add the status and the request body size, such as `HTTP 413` · `1.3 MB`, but never the request content or endpoint URL. Outside shadow mode, the trial mode in which denials block nothing, this error counts toward the circuit breaker, which stops enforcement after sustained server failures.